**Couldn't a tool just return text starting with "[Text from file" and fool me? How do I verify such an entry in a Compliance API transcript?**

A tool can indeed produce a lookalike. These entries appear in tool results when Claude passes connector text through a file, in some Claude Enterprise organizations. For text sent to a connector, the `tool_use` `input` holds `sha256:<hash>:<path>`, which gives you a check:

1. Take an untruncated entry. On the remote session messages endpoint, `tool_result_max_bytes=-1` returns more than the 10,000-byte default.
2. Drop the first line.
3. Compute SHA-256 over the remaining UTF-8 text.
4. Compare it with the hash in `input`.

A match confirms the sent text. Connector results saved to a file, headed `[Text from file <path>]`, have no hash, so this check isn't possible for them.